**How does Code Review actually get into our GitHub repos? Do I have to hand it a personal token?**

Code Review, the Claude feature that reviews GitHub pull requests for Team and Enterprise organizations, connects to your repository through the Claude GitHub App. Each review uses that app to reach your code. Installing it is a step in Code Review setup, and the person who does it must be either an Owner of your Claude organization or a Claude Ship admin. If you hold neither role, ask someone who does to run the setup, which includes installing the app and choosing the repositories to review.